`secret_value_wo` is a write-only argument of `anthropic_beta_vault_credential` in the Anthropic Terraform provider (beta), meaning Terraform sends it to the API and keeps no copy in state or plans. Editing this value alone has no visible effect. Terraform can't detect when a write-only value changes, and the API never returns secrets. For the edited value to be sent, the companion `_wo_version` argument has to change too.